The Taokeh connector, which links Claude to one company in the Taokeh accounting software, has a reading side for questions about the business. A user can ask Claude about sales, cash, who owes the business money, stock, expenses, payroll, or the profit and loss for any period. According to Taokeh's listing in the Claude marketplace, the figures come straight from the ledger.